**I'm putting together a budget for our group, and I was told premium seats on the Claude Team plan run $125 a month no matter how you pay. Is that accurate?**

Not as of January 28, 2026. On that date Anthropic introduced a new annual discount for premium seats on the Claude Team plan, so the price came to depend on how the seat is billed. With the annual discount, a premium seat was priced at $100 per month. The $125 per month figure applied when the seat was billed monthly. That is a difference of $25 per month for each premium seat. Premium seats are the Team plan's higher-usage seat type, with five times the usage of its standard seats.